# What AI Fluency Means in the Claude Academy Course for Students

Claude Academy offers a course called AI Fluency for Students. Its first lesson, "Welcome to AI Fluency for students", has two learning goals: a student who finishes it should understand what content the course covers, and should be able to explain why AI Fluency is an essential skill for students.

The course defines its central term with four words. AI Fluency is using AI effectively, efficiently, ethically, and safely. All four qualities belong to the definition, so getting a useful result quickly covers only part of it. Ethical use and safe use are named alongside effectiveness and efficiency.

That definition shapes what the course teaches. AI Fluency for Students does not concentrate on temporary tips, on prompts, or on particular tools. It teaches enduring principles, and the purpose of those principles is to help a student decide thoughtfully when to use AI and how to use it. The question of when matters as much as the question of how, because a student first has to judge whether AI belongs in a task at all.

The course also looks past a student's current classes. It sets out to prepare students for a future in which AI fluency is essential, which fits its emphasis on principles that last over advice that is temporary or tied to one tool.